**Q: Our gateway sends logged-out visitors to a login page, which works nicely in a browser. But Claude Desktop never begins signing in to the MCP server behind it. What am I missing?**

The redirect is the problem. Claude Desktop starts OAuth sign-in to a managed MCP server when an unauthenticated request is answered with HTTP `401`. A redirect to a sign-in page doesn't start it.

The requirement covers the MCP server itself and any gateway that you run in front of it. Change your gateway so that requests to the MCP server that carry no authentication get a `401` status in place of the redirect.